To estimate what a discounted retry saves, count just one quantity: how much the refusing Claude model read from its cache. If that was 100,000 tokens and the fallback model charges $5 USD per million input tokens, caching them again falls from $0.625 USD to $0.05 USD. Another model can give a different result, because the price of a cache read varies by model. Nothing else on the bill shrinks, neither the refusal nor the retry's remaining tokens. This narrow discount is fallback credit, the Messages API beta `fallback-credit-2026-07-01`.